**Keeping large command output within token limits**

A shell command run for Claude's bash tool can print enough text to cause token limit problems. The Claude API does not truncate tool results and rejects an oversized request, so shortening the output is the application's job. One Python approach keeps the first 100 lines and appends a note with the original length:

```python
def truncate_output(output, max_lines=100):
    lines = output.split("\n")
    if len(lines) > max_lines:
        truncated = "\n".join(lines[:max_lines])
        return f"{truncated}\n\n... Output truncated ({len(lines)} total lines) ..."
    return output
```

The cutoff is set by the `max_lines` parameter of this example helper, `truncate_output`.